A warning on stderr during secret store selection, or a footer in the web client's settings dialogs, may be the only hint that MCP Inspector v2 found no usable OS keychain. Typical hosts are Android/Termux, a headless server or SSH session lacking a D-Bus session, and Linux without libsecret or a running Secret Service. Without being asked, the Inspector then writes its credentials to a file that stays unencrypted until you supply a key: `~/.mcp-inspector/secrets.json`.